**Date-versioned tool types in the `tools` array of the Claude Messages API (beta)**

The `tools` array of the beta `POST /v1/messages` endpoint accepts custom tools (`BetaTool`) and also tool types whose names end in a date version:

- Bash: 20241022, 20250124
- Code execution: 20250522, 20250825, 20260120, 20260521
- Computer use: 20241022, 20250124, 20251124
- Text editor: 20241022, 20250124, 20250429, 20250728
- Memory: 20250818
- Web search: 20250305, 20260209, 20260318
- Web fetch: 20250910, 20260209, 20260309, 20260318

The date appears in the object name, as in `BetaToolBash20250124` or `BetaCodeExecutionTool20260521`.